# On-call card: sorting Compliance API 400s by how the message begins

Many Claude Compliance API rejections share status 400 and type `invalid_request_error`. Resending such a request unchanged does not help. For a person reading logs, the opening words of `error.message` show which part of the request to edit.

| Message begins with | What to edit |
| --- | --- |
| `anthropic-version: header is required` | The headers |
| `Unknown query parameter:` | A parameter's name |
| A parameter name and a colon | That parameter's value |

**Headers.** The request left out `anthropic-version`. This message comes from some endpoints only, such as the Security posture endpoint. Put an available API version in the header on all requests, not just the one that failed.

**Names.** The API rejects parameters that an endpoint does not define; it does not ignore them. Read to the end of the message, since near misses (brackets where a dot belongs, or a dropped `[]`) come with a suggestion: `Unknown query parameter: 'created_at[gte]'. Did you mean 'created_at.gte'?`

**Values.** The name was accepted, but the value broke the constraint stated after the colon. Two examples:

```text
limit: Input should be less than or equal to 1000
activity_types[].0: Input is not one of the permitted values.
```

In the first, the number is the maximum for the endpoint that was called. Another list endpoint can have a different `limit` range, so don't write 1000 into a setting shared by all of them. In the second, the `.0` after the name gives the position of the offending array element, which is not a supported activity type.

When escalating to support, include the `request-id` response header value.